**Why does my SPIRE entry only match pods on one node?**

*We're wiring up Claude API Workload Identity Federation (WIF). I registered the workload with `-parentID spiffe://prod.example.com/spire/agent/k8s_psat/prod-cluster/NODE_UID`, filling in a real UID, and expected it to cover the whole cluster.*

That `parentID` is the auto-generated agent ID of a single node, so the registration entry, the record mapping selectors to a SPIFFE ID, is limited to that node. The cluster name appearing in the path does not widen its reach.

To register the workload cluster-wide, make a node alias the entry's parent. Parented that way, the entry matches workloads on every node. The SPIRE Kubernetes quickstart takes this same node alias approach.